A release engineer's deploy tool asks two questions in a row during one tool call: which service, then which version. In her cloud sessions at claude.ai/code, the second question sometimes runs out of time, although she assumed that each question had its own clock.

Her remote MCP server uses elicitation, the Model Context Protocol mechanism for asking the person for input mid-call. In Claude Code on the web, on specification version 2026-07-28, she should plan for 60 seconds counted from the start of the tool call, and all requests in that call share those 60 seconds. A slow first answer therefore leaves less time for the second.

Sixty seconds is a planning figure, because Claude can wait longer. Her server should not discard its state at the one-minute mark. It should accept an answer and its `requestState` for at least four minutes after it sends a request.